**Code review: paths in a Claude Code plugin marketplace**

A pull request adds a plugin called `my-plugin` to a Claude Code marketplace, a catalog whose entries point at plugins. The reviewer leaves three comments about paths.

*Comment 1, on the path that names the plugin's MCP server file.*

```diff
- ./sub/../x.json
+ ./servers/x.json
```

The original path ends up inside the plugin, but Claude Code rejects a `..` part even then. Users would see this message:

```text
mcp-servers path not read: ./sub/../x.json is absolute or has a ".." part
```

The rest of the plugin would load, but the servers defined in that file would be absent, because the file is never read. The same rule covers LSP server files. Keep the file inside the plugin directory, and name it in the manifest or marketplace entry with a path that begins with `./` and contains no `..`.

*Comment 2, on the plan to reuse this server file from a second plugin in the same marketplace.*

Pointing the second plugin at the file with a `..` path would trigger the same `path not read` message. Link the file into each plugin with a symlink instead, and follow the marketplace symlink rules when you create the links.

*Comment 3, on the `source` value of the marketplace entry.*

```diff
- "source": "./plugins\\my-plugin"
+ "source": "./plugins/my-plugin"
```

On macOS and Linux, Claude Code refuses an entry path that has a backslash anywhere after the leading `./`, so the plugin wouldn't install there. Write `source` as a plain relative path with forward slashes. If that path crosses a symlink, keep the link pointed inside the marketplace directory.